**Q: Someone told me Claude's thinking progress updates are generally available on the first-party API and in beta only on the clouds. Accurate?**

**A:** Not accurate. Progress updates, the readable `thinking` blocks you get with `display: "updates"`, are in beta on the Claude API too. The same beta status covers Amazon Bedrock, Claude Platform on AWS, Microsoft Foundry, and Claude Models on Google Cloud, whether Anthropic managed or Google managed. The beta's name is `thinking-display-updates-2026-08-18`. One platform has a specific instruction for sending it: on Amazon Bedrock's bedrock-runtime, the name belongs in the `anthropic_beta` array within the request body.

```json
"anthropic_beta": ["thinking-display-updates-2026-08-18"]
```

With Anthropic's Python SDK on the Claude API, it goes in the `betas` list of `client.beta.messages.create`.